**Q: Which close-out notes actually get cited in a Claude for Manufacturing breakdown diagnosis?**

Two kinds pass the template check, the step in which the breakdown-diagnosis skill of Anthropic's Claude for Manufacturing plugin groups technicians' close-out notes by exact text before citing any.

The first is the same failure recurring on siblings, meaning other assets of the same model. The skill says this is exactly what the sibling search is for, and it has Claude cite it as a fleet pattern for that model, with the work orders named.

The second is a note that appears only once. That note is the asset's own evidence and is cited as such. Identical text on assets of different makes is the excluded case: it is treated as a template and never cited as this machine's evidence.